**Joining a Zoom meeting with video off and audio on**

Transcription needs audio, while bots typically don't need video, so the bot in the Zoom plugin's meeting-bots guide joins with these two settings:

```cpp
param.isVideoOff = true;   // Bots typically don't need video
param.isAudioOff = false;  // Need audio for transcription
```

Here `param` is a `JoinParam4WithoutLogin` reference, which also receives `meetingNumber`, the display name in `userName` and the password in `psw`. It refers to a member of the Meeting SDK's `JoinParam`, whose `userType` is set to `SDK_UT_WITHOUT_LOGIN` and which is finally passed to `m_meetingService->Join(joinParam)`.